**`budget`: one field, two rules for adding it**

`budget` appears on both sessions and deployments in Claude Managed Agents (beta, header `managed-agents-2026-04-01`), and the two differ in when it can be added.

- On a session, `budget` is set only at creation. Session update can change or remove it, but can never add one.
- On a deployment, which fires sessions on a schedule, `budget` can be added where none exists and can be re-added after it has been cleared.